Mentioning a user group in Slack requires a permission that older installations of the Claude app don't have. In a workspace whose Claude app predates that permission, a request to notify a group through Claude Tag gets a different response: Claude answers with re-approval guidance and doesn't mention the group. The next step is to ask a Slack admin to re-approve the app.